# How to stream a structured output in the Anthropic Python SDK, version 1

Structured output lets you hand the SDK a class, here called `Order`, through the `output_format=` argument and receive the response parsed into that type. Follow these steps when you also want the response streamed.

**1. Drop `stream=True` from `parse()`.** The `parse()` helper only ever makes a non-streaming request. In `0.x` it had a `stream` argument, but `client.messages.parse(..., output_format=Order, stream=True)` never worked and would crash. Version 1 removed the argument from both `messages.parse()` and `beta.messages.parse()`.

**2. Open the streaming helper with the same class.** `client.messages.stream()` supports the same structured output types as `parse()`. Iterate over the events, then take the parsed object from the final message:

```python
with client.messages.stream(..., output_format=Order) as stream:
    for event in stream:
        ...
    order = stream.get_final_message().parsed_output
```

**3. Test for the right class if you pass the stream around.** The object that `client.messages.stream()` yields is a `MessageStream` (`AsyncMessageStream` on the async client). These classes stopped inheriting from `Stream` and `AsyncStream` many releases before version 1, and a compatibility shim kept `isinstance(obj, anthropic.Stream)` passing with a `DeprecationWarning`. Version 1 dropped the shim, so that check evaluates to `False`. Name the concrete class:

```python
from anthropic.lib.streaming import MessageStream

if isinstance(obj, MessageStream):
    ...
```

Keep `Stream` in a check only when the object really is the raw stream returned by `create(stream=True)`.